**Sharing a customized /call-summary**

A customized `/call-summary` skill in Claude Cowork carries the user's theme taxonomy, segment splits and brief format. It can be shared with teammates, so anyone on the CS or sales team can run it on their own calls. As a result, product hears the same theme names from every region. The skill originates in the Sales plugin and clusters call transcripts into themes.